**Did Anthropic release something for charities in late 2026? I heard it was only for a few big organizations.**

Anthropic did release something, but it was not limited to a few large groups. In an article titled "Expanding Claude for Nonprofits," dated Oct 26, 2026, Anthropic introduced a new Claude for Nonprofits plugin and said that it brings new skills to every verified nonprofit organization. The condition Anthropic stated is verification as a nonprofit. According to Anthropic, the plugin takes on "the operational work that stretches small teams" in three areas: fundraising, marketing and hiring. Small teams, in other words, are the ones Anthropic named as carrying the load the plugin is meant to take on.